`opus`, as a model name in third-party (3P) Claude Desktop deployments on Foundry, changed from Opus 4.6 to Opus 5.5 in v18.19841.1 (2026-12-01). The change did not apply where an `inferenceModels` entry has `anthropicFamilyTier` set to `opus`. In the same release, new Foundry sessions with no `inferenceModels` started on Sonnet 5.5. If an older Code conversation says that the model isn't available, the user types:

```
/model default
```